**Decision guide: Claude shows an error, so do you wait or act?**

Match the wording that the Claude app displays to one of these cases.

**Wait a few minutes.** "Due to unexpected capacity constraints, Claude is unable to respond to your message. Please try again soon." Claude's infrastructure is under high demand system-wide. The condition is temporary and is not an outage, so retry in a few minutes.

**Wait until a stated time.** "5-hour limit reached - resets [time]" or "You've reached your weekly limit. It resets [day] at [time]." You have used up one of your plan's limits and do not have usage credits (pay-as-you-go usage beyond plan limits) enabled. The message tells you when Claude becomes available to you again.

**Look at the team, not at yourself.** "You've reached your team's shared daily usage limit" or "You've reached your team's shared weekly usage limit." Your Team plan caps the combined usage of all members. Since that cap is counted apart from your personal limits, it can appear while you still have usage remaining.

**Change the message.** "Your message will exceed the length limit for this chat. Try attaching fewer or smaller files or starting a new conversation." The input is over the maximum length allowed and needs shortening before you send it.

**Change your browser setup.** "There was an error logging you in," or a similar generic login error. Make sure no VPN is in use, disable active browser extensions, and clear the cache and cookies. If the error continues after that, check Claude's status page for active incidents.